# How to wait for a Claude Managed Agents turn by polling (Python SDK)

Polling reads a session's events with repeated `events.list` calls. It does the same job as streaming with `client.beta.sessions.events.stream`, and it suits short tasks and production code that shouldn't hold a long-lived HTTP connection. If you want to watch live progress on work that takes more than a few seconds, stream instead.

The steps below assume an existing `client` and `session` (one run of an agent inside an environment).

1. Send the task as a `user.message` event.
2. Sleep two seconds, fetch the events and look at the last one.
3. Stop if the session terminated or the turn ended.
4. Walk the events and read the `agent.message` text.

```python
import time

client.beta.sessions.events.send(
    session_id=session.id,
    events=[{
        "type": "user.message",
        "content": [{"type": "text", "text": "Make the failing tests pass."}],
    }],
)
while True:
    time.sleep(2)
    events = client.beta.sessions.events.list(session.id).data
    last = events[-1] if events else None
    if last and last.type == "session.status_terminated":
        break
    if (
        last
        and last.type == "session.status_idle"
        and last.stop_reason
        and last.stop_reason.type == "end_turn"
    ):
        break

for ev in events:
    if ev.type == "agent.message":
        for b in ev.content:
            if b.type == "text":
                print(b.text, end="")
```

The `end_turn` check is necessary because a session goes idle whenever it waits for input, including when a custom tool call needs a response.

Because the approach is stateless, it outlasts a process restart and composes cleanly with queue workers and webhook handlers. The price is latency and hidden progress. Nothing new appears between polls, so the two-second sleep limits how fresh your view is, and a long turn seems silent until it is done.